**Expo Observe tools in the Expo connector**

The Expo connector on the Claude marketplace lists ten tools prefixed `observe_`, for use with Expo Observe, which the connector's observability feature uses to query errors, metrics, traces, sessions and events:

- `observe_errors`
- `observe_error_breakdown`
- `observe_error_occurrences`
- `observe_events`
- `observe_event_names`
- `observe_metrics`
- `observe_metrics_summary`
- `observe_routes`
- `observe_session`
- `observe_span_names`